Catching a code issue at the moment it is introduced, instead of waiting for a CI (continuous integration) pipeline or a pull request, depends on analysis running after each edit. SonarSource's SonarQube plugin for Claude does this through PostToolUse hooks, which start SonarQube analysis automatically after every file edit with no manual step. This happens only when Agentic Analysis is enabled, and Agentic Analysis works only on SonarQube Cloud where the organization's admin settings have those features turned on.